**617 lines written from one incident**

A file of 617 lines encodes every step Anthropic CI engineer Sachin Malhotra takes in a typical investigation of shadow divergence bugs. Claude created it after working through an incident with him turn by turn. Files of this kind keep the orchestrator agent and its executor subagents from searching blind in the team's Claude Tag on-call setup. As Malhotra explained in August 2026, the agents follow an investigation skill backed by more detailed markdown references, organized by bug class.